Slack's mrkdwn markup syntax has its own markers for emphasis, as listed by the `slack-messaging` skill in the partner-built Slack plugin of anthropics/knowledge-work-plugins. Bold takes single asterisks, italic takes underscores and strikethrough takes tildes:

```
*text*   bold
_text_   italic
~text~   strikethrough
```

The skill warns against Markdown's double-asterisk form, `**bold**`, and counts it among the common mistakes to avoid.